On prompt caching for the Messages API, the `claude-api` Agent Skill gives Claude three things: prefix-stability design, breakpoint placement, and an audit for silent invalidators, meaning whatever invalidates the cache unnoticed. Batch processing is a further topic in the same skill. Batches on the Messages API are processed offline and run at 50 percent cost.